**Q: We maintain a legacy service pinned to an older Jackson. What's the floor for the Anthropic Java SDK, and will it paper over old Jackson bugs?**

The minimum compatible version is Jackson 2.13.4, and higher versions are compatible too. The Anthropic Java SDK relies on Jackson, a JSON library, to serialize and deserialize JSON, and by default it depends on version 2.19.4.

Meeting the minimum doesn't shield you from every defect. Older Jackson releases have bugs that can affect the SDK, and the SDK does not work around all of them. For those cases it expects you to upgrade Jackson. A pin at 2.13.4 or above is therefore compatible, but if you hit one of these bugs, the expected fix is a newer Jackson version.